**The `model` setting in Claude Code**

The `model` setting in Claude Code takes one of two things: a model alias, such as `opus` or `sonnet`, or a model name. What counts as a model name depends on the provider:

- Anthropic API: a full model name, such as `claude-opus-5-5`
- Amazon Bedrock: an inference profile ID or ARN
- Microsoft Foundry: a deployment name
- Google Cloud's Agent Platform: a version name

An alias saves you from remembering exact version numbers.